**New to this: if we hold our own S3 bucket for Enterprise Frontier Safeguards, does Anthropic get one big role in our AWS account?**

Anthropic gets several roles, split by job. The CloudFormation template for Enterprise Frontier Safeguards names each IAM role `anthropic-efs-${RoleDigest}-<purpose>`, where `RoleDigest` is a 20-character parameter that makes the names specific to your stack. Among the roles are:

- `anthropic-efs-${RoleDigest}-ingest`, for writing
- `anthropic-efs-${RoleDigest}-read`, for reading
- `anthropic-efs-${RoleDigest}-maintenance`, for maintenance
- `anthropic-efs-${RoleDigest}-media-erasure`, for erasing media
- `anthropic-efs-${RoleDigest}-verify`, for the Console's "Test setup" and later checks

Each of these has a policy of its own. The list is partial: every stack has seven roles in total, used or not, so that a later choice of what to keep in the bucket needs no stack update.